**Telling "waiting on you" apart from other idle states in a Ruby Managed Agents loop**

A Claude Managed Agents session can go idle because it needs something from the client, such as a decision on a paused tool call. Leaving the stream then would be premature: the Ruby loop should stay connected and reply to every paused call where that call's event arrives. For any other idle reason, it exits. The distinction lies in the stop reason of the `:"session.status_idle"` event, whose type is `:requires_action` in the waiting case.

```ruby
# stream comes from client.beta.sessions.events.stream_events(session.id)
stream.each do |event|
  if event.type == :"session.status_idle"
    break unless event.stop_reason.type == :requires_action
  end
end
```